**Incident review: large uploads that nobody inspected**

*An illustrative scenario for Inference hooks, which are available only to Claude Enterprise organizations. File checks are in beta.*

**Setup.** The organization's AI security server, the HTTPS service that returns allow or deny verdicts to Anthropic, sat behind a proxy that capped request bodies at 25 MiB. **Check files** was on, shadow mode was off, and **Failure handling** was set to **Allow the request**.

**What happened.** An Owner turned on **Send file content** and kept the default file size limit of 30 MiB. A member then uploaded a 24 MiB document. A file frame with content is about a third larger than the file, so the request was roughly 32 MiB, and requests aren't compressed. The proxy answered HTTP `413`.

**Effect.** A `413` isn't a deny. It is a webhook failure like any other, so under **Allow the request** the document proceeded uninspected. Outside shadow mode these failures count toward the circuit breaker, and when repeated uploads tripped it, prompt checks stopped too.

**Cause.** One of two steps was required before content was turned on: accept bodies up to 64 MiB, which no frame of any kind exceeds, or have an Owner lower **Largest file size (MB)** so that file frames fit. At the default limit a frame can reach about 40 MiB, and many servers' defaults are far lower.

**Limits of the follow-up.** The server's records couldn't list every upload, even after the fix. Anthropic can refuse a file over the size limit without sending a frame, and it can let through a file that no file check covers. When it has to send content and can't read the file, no frame is sent and **Failure handling** decides.